**Q: Claude asked for two tools in one response. One reply message per result, or one message total?**

One message total. When a Claude API response has several `tool_use` blocks (tool requests), send every result back together in a single user message, with one `tool_result` block for each call. Each block's `tool_use_id` is the `id` of the request it answers. For two calls in the Anthropic Python SDK, where `first` and `second` are the `tool_use` blocks and `result_1` and `result_2` are their outputs:

```python
messages.append({"role": "assistant", "content": response.content})
messages.append({
    "role": "user",
    "content": [
        {"type": "tool_result", "tool_use_id": first.id, "content": json.dumps(result_1)},
        {"type": "tool_result", "tool_use_id": second.id, "content": json.dumps(result_2)},
    ],
})
```

Finish running all the requested tools before making the next request.